Who has to type the beta header depends on how the IP allowlist request is sent. With the Anthropic SDK or the `ant` CLI, the tool attaches it on the caller's behalf. With hand-built HTTP requests to `/v1/organizations/ip_allowlist`, the caller supplies it each time, along with `anthropic-version`, which no request may omit. Managing the allowlist through the Claude Admin API is a beta feature, and the header that it needs is `anthropic-beta` with the value `admin-ip-allowlist-2026-10-22`.